**`anthropic-version` and `x-api-key` on the generated file metadata endpoint**

`anthropic-version` and `x-api-key` are the two headers defined for the Claude Compliance API endpoint `GET /v1/compliance/apps/chats/generated-files/{claude_gen_file_id}`, which returns metadata for a file that the assistant created via tool use. Both take string values. They differ in one respect: `x-api-key` is marked optional, while `anthropic-version` carries no optional marking.